To save effort, a developer at a drone surveying firm plans one vault with logins for both of the firm's issue-tracker accounts, hoping the agent will pick the right one from the prompt. The accounts, `acme-prod` and `acme-sandbox`, sit behind a single MCP server URL.

A Claude Managed Agents session uses one credential for each server URL, so the choice is made through vaults. With workload authorization grants (beta, available by request), he creates a `wag` credential per account, puts each in a separate vault, and sets `aud_tenant`, the account's identifier on the authorization server, to the matching name.

```python
prod = client.beta.vaults.create(display_name="Tracker prod")
sandbox = client.beta.vaults.create(display_name="Tracker sandbox")
```

These Python SDK calls create the two vaults. Each session then references only the vault for the account it should use.